**Prompt Review: Asking Claude in Claude.ai for an Excel Status Tracker**

The draft under review already names its data sources. Its output instruction reads:

```
Make a spreadsheet of the project's tasks and make it look nice.
```

**Comment 1: no fields.** Claude is left to choose the columns. List them per task: the owner and what that person is working on; the current status, as not started, in progress, blocked or done; any blockers and how long they have been stuck; and notes from updates about plans and challenges.

**Comment 2: no spreadsheet features.** Claude can build working features into an Excel tracker when asked, so name them.

**Comment 3: nothing about gaps.** A work stream may have no Slack discussion, or its Drive files may not have been updated. An entry reading "no progress documented" is better than a gap silently smoothed over, so tell Claude how to handle missing information.

**Comment 4: "look nice" is vague.** Claude can fall back on default fonts, colors and styles. Specific requests produce better design.

Revised instruction:

```
For each task, show the owner and what they're working on, current status
(not started, in progress, blocked, done), any blockers and how long
they've been stuck, and notes from their updates about plans and challenges.

Create an Excel tracker with visual status indicators, cell comments with
context from sources (so I can hover and see the details), dropdown menus
for status and priority, and data bars showing progress visually.

If you don't find information for a work stream, note that explicitly
rather than omitting it.

Avoid standard blues and grays. Select typography that feels modern and
confident, not generic corporate.
```